One subject can begin to take over the main thread that a person uses to follow the work of the proactive agent Claude Duet. The remedy is to give that subject a thread of its own. Splitting it off doesn't mean starting with a blank memory, because the new thread and the main one have the same memory. Claude Duet calls this kind of topic-specific thread a channel.